**Choosing the day for a backfill**

A data engineer at a publishing house is loading the history of Claude artifact creation into a warehouse. His first draft of the script starts in November 2025 and formats days like `09/01/2026` in the office's local time zone.

All three choices need to change. In the Claude API, `GET /v1/organizations/analytics/artifacts` (Get Artifact Activity) takes a required `date` query parameter that selects the single day to report on. The value is a UTC date in YYYY-MM-DD format, and it can be no earlier than 2026-01-01. His loop should begin on that day and make one request per UTC day, using an API key with the `read:analytics` scope.

```bash
curl -G https://api.anthropic.com/v1/organizations/analytics/artifacts \
    -H 'anthropic-version: 2026-10-21' \
    -H "Authorization: Bearer $ANTHROPIC_API_KEY" \
    -d 'date=2026-01-01'
```